Paolo manages tooling for a news desk and has just turned off an unfamiliar Claude API key. He would like to ask whoever made it what it was for, and has been polling the team chat without luck.

The `APIKey` object that the Claude API's Disable API Key endpoint returns includes `created_by`, which identifies the actor that created the key. It holds an `id` and a `type`, either `"user"` or `"service_account"`:

```json
"created_by": {"id": "user_01WxYzAbCdEfGhJkMnPqRsTu", "type": "user"}
```

This field will not always give him an answer. It is `null` when the creator is not recorded, which is the case for legacy, workload-identity-federated or system-created keys. The creator is also reported separately from `principal`, the field for whom the key acts as.